**Asking Opus 4.7 for an effort level of its own**

Gareth runs a refactoring agent on Opus 4.7 and wanted to try that model's own effort setting on a difficult migration. He also has a shared configuration that runs against other models, and he worried the value would break those runs.

Version 0.1.74 of the Claude Agent SDK for Python added `"xhigh"` to the `effort` Literal, the set of strings accepted for `effort`, on both `ClaudeAgentOptions` and `AgentDefinition`. At that release it was described as an Opus 4.7-specific level that falls back to `high` on other models.

```python
options = ClaudeAgentOptions(effort="xhigh")
```

Under that description, Gareth's Opus 4.7 runs used `"xhigh"`, while runs on other models received `high`. He noted this in his test log so that comparisons between models listed the effort actually applied.